**`usage.active_seconds` on a session**

`usage.active_seconds` (`usage.activeSeconds` in Java and PHP, `Usage.ActiveSeconds` in C# and Go) is the running time on which a Claude Managed Agents (beta) session's runtime cost is priced. At the session level, time during which several threads are active at once is counted a single time. The field sits beside `usage.list_cost`, the session's consumed cost at public list rates. The session object also carries its `budget`, so the cap and the tracked spend can be read together.